To keep Zoom Video SDK callbacks flowing in a Windows console program without using 100% CPU, drain the message queue and then pause briefly with `Sleep(10)`. Draining is done by `while (PeekMessage(&msg, NULL, 0, 0, PM_REMOVE))`, which calls `TranslateMessage(&msg)` and `DispatchMessage(&msg)` for each message and breaks out when it sees `WM_QUIT`, setting `running` to false. Both steps sit inside an outer `while (running)` loop placed after `joinSession()`. This pattern is the "Console Application (No GUI)" fix in the Zoom plugin for Claude.

```cpp
if (msg.message == WM_QUIT) {
    running = false;
    break;
}
```